**Briefing for an accountant receiving a tax-prep packet**

A client who uses Anthropic's small-business plugin may hand over a packet made by its tax-prep skill. These are the rules that the skill sets for Claude when preparing that packet.

**Status of the material.** The packet is prep material for a CPA, and its header says so. Claude is instructed to give no tax advice and never to file anything.

**Assumptions.** No assumption behind a tax figure may be hidden. The accountant should find the tax bracket, the business type, any state taxes that were excluded and any deductions that were not applied, all listed as levers that can be adjusted.

**Payees.** Names that look alike are not combined automatically. If the records contain both "John Smith" and "John A. Smith", the pair is flagged and a human makes the decision.

**Format.** An owner whose stored output preference is "Best for skill" receives the visual artifact, an HTML rendering of the packet cover. The skill picks this form because the output serves as the owner's review page before the material goes to the accountant.

**Closing checklist.** The deliverable ends with next steps addressed to the accountant. It covers four things:

1. Missing W-9s to collect.
2. Assumptions to verify.
3. Open book items that could move the number.
4. Deadlines to hit.

The calculations are US federal. A business outside the US gets the closed-books packet in place of a US estimate or 1099 list.